Marco, a real estate agent, followed Claude Academy's design example and now has a folder called design-elevation that Claude generated for him. It contains a main instruction file and five others. He is unsure whether to keep only the main file or paste pieces of it into the chat each time he wants a listing brochure.

The folder is a Claude Skill, a packaged process that Claude can apply in any conversation. To use it, Marco adds the entire design-elevation folder to his skills directory, meaning SKILL.md together with its reference files. The next time he requests visual output, Claude automatically consults those files, and he receives elevated results without specifying design requirements each time. Code execution and file creation must be on in Settings > Capabilities > Skills for Claude to use the Skill.